A cookbook author sees whole chapters of her book pasted onto a recipe blog. She is sure she never allowed it, and she needs a sentence that says so in the form a hosting company expects.

For a DMCA takedown notice, the takedown skill in the ip-legal plugin of `anthropics/claude-for-legal` adapts this wording from the statute:

"I have a good faith belief that use of the copyrighted material described above is not authorized by the copyright owner, its agent, or the law."

This is the good-faith belief statement, the fifth of six required elements, and it comes from §512(c)(3)(A)(v). Before drafting, the skill checks whether the sender has confirmed ownership or takedown authority through an exclusive license, confirmed the use is unlicensed, considered fair use, and reviewed the accused content directly. A "no" on any of the four means pausing.